**Reading the date on an MCP version**

Priya, a librarian who maintains a small catalog-search connector for her branch, sees `2026-07-28` in a log and assumes it is the day her server was last built. She wonders why it never matches her deployment calendar.

The string is a Model Context Protocol (MCP) version identifier. MCP names its versions with strings in the format `YYYY-MM-DD`, and the date marks the last day on which backwards incompatible changes were made to the protocol. It describes the protocol, so Priya's own build dates have no bearing on it.

She should read `2026-07-28` as "the protocol last changed incompatibly on 28 July 2026" and treat it as an exact string. Backwards-compatible updates do not move the date, so it does not tell her when the specification was last edited either.